**.NET and Claude on Bedrock: credentials and global routing**

*A C# developer wonders:* How does the Anthropic SDK pick up my AWS credentials for Amazon Bedrock, and what if they're absent?

Build an `AnthropicBedrockClient` (namespace `Anthropic.Bedrock`) from `AnthropicBedrockCredentialsHelper.FromEnv()`, and add `?? throw` to fail clearly when no credentials are configured. A `global.` model prefix gives global cross-region inference:

```csharp
using Anthropic.Bedrock;
using Anthropic.Models.Messages;

AnthropicBedrockClient client = new(
    await AnthropicBedrockCredentialsHelper.FromEnv()
    ?? throw new InvalidOperationException("AWS credentials not configured.")
);

var response = await client.Messages.Create(new MessageCreateParams
{
    Model = "global.anthropic.claude-opus-4-6-v1",
    MaxTokens = 256,
    Messages = [new() { Role = Role.User, Content = "Hello, world" }],
});
```

On Bedrock, Claude Opus 4.6 and other models numbered 4.6 or lower don't support API version `2026-10-21`, the latest SDK's default, and can answer it with a 400. Pin an SDK version from before that change.